An engineer at a Claude Enterprise organization who plans to script RBAC (role-based access control) groups, spend limits or analytics first needs the primary owner's help. Only a scoped key, made by that owner in claude.ai with the matching scopes, is the right credential; an `sk-ant-admin` key is not. Custom-role reads call for `read:members`. With that key, current Anthropic SDK releases offer `client.beta.organization.rbac_groups`, `.rbac_roles`, `.spend_limits` and the Claude Enterprise Analytics API at `.analytics`.